**Q: Is `ant --profile` just shorthand for exporting `ANTHROPIC_PROFILE`?**

They behave differently. In the Anthropic SDK's credential order for Claude Platform, `ANTHROPIC_PROFILE` ranks third, so `ANTHROPIC_API_KEY` or `ANTHROPIC_AUTH_TOKEN` beats it. The `ant` CLI's `--profile` flag, which selects a named configuration profile, does not follow that order.

With the latest version of `ant`, API requests that use a profile passed through `--profile` disregard three variables: `ANTHROPIC_API_KEY`, `ANTHROPIC_AUTH_TOKEN` and `ANTHROPIC_BASE_URL`. An exported key therefore doesn't displace the flagged profile, and an exported base URL isn't applied to those requests either. Check that your `ant` installation is current before relying on this.